A JSON-encoded string is the form that structured data takes in a `tool_result` for programmatic tool calling, the Claude API feature in which Claude's code calls tools (code execution version `code_execution_20260120` or later). The block goes in a `user` message that contains only `tool_result` blocks, and the result is passed to the running code.

```json
{
  "role": "user",
  "content": [
    {
      "type": "tool_result",
      "tool_use_id": "toolu_abc123",
      "content": "[{\"customer_id\": \"C1\", \"revenue\": 45000, \"orders\": 23}, {\"customer_id\": \"C2\", \"revenue\": 38000, \"orders\": 18}, ...]"
    }
  ]
}
```